**Before and after: what Claude Code 2.1.354 changed for hooks, MCP, plugins and `/rewind`**

MCP servers are the servers that supply Claude Code with tools through the Model Context Protocol, and `mcp_tool` hooks are hooks that depend on such a server. Several of these behaviors differ on either side of version 2.1.354.

**In 2.1.353.** An MCP sign-in started by Claude gained a second question inside Claude Code.

**In 2.1.354.** That second question went away, and sign-ins that Claude starts finish from the browser again.

**Hooks with an unstable server.** Earlier, an `mcp_tool` hook blocked when its server restarted or its connection kept dropping. Version 2.1.354 made it retry instead, which means the hook may run twice. An author who wants a block when the retry fails sets:

```json
"onFailure": "block"
```

**Managed `PostToolUse` hooks.** These hooks can rewrite the output of a tool call. Since 2.1.354, a failed tool call stays an error when they do so, and a managed hook can't turn the failure into a success.

**Plugins from npm.** Starting with 2.1.354, npm 7 is the minimum version for plugins installed from npm. A wrapper around `npm` has two conditions to meet: it passes on `NODE_OPTIONS`, and it stays in the same folder.

**Going back to an earlier prompt.** When the prompt picked in `/rewind` comes from before a resume or a `/branch`, the current permission mode is kept as of 2.1.354. One exception remains: picking a plan mode prompt still turns plan mode on.